Oskar is the lone IT administrator at an engineering consultancy, and he automates chores with PHP scripts. Three tasks around the company's Claude organization are still manual: setting up where telemetry is sent, adjusting a workspace's rate limits when a project ramps up, and ending people's sessions on all their devices.

The Anthropic PHP SDK gained support for each of them in autumn 2026. Version 0.58.0 (2026-10-14) added telemetry destinations to the Admin API, along with an endpoint for testing a telemetry destination. Version 0.60.0 (2026-10-20) added workspace rate-limit updates to the Admin API. Version 1.6.0 (2026-11-05) added support for signing organization members out everywhere.

Oskar needs 1.6.0 or later to script all three. Getting there from a 0.x release passes through 1.0.0, whose support for API version 2026-10-21 was marked as a breaking change.